**Q: Our issue tracker and wiki are only reachable from behind our firewall. Should I build a remote connector for Claude, or something else?**

Build an MCP Bundle (MCPB) instead. An MCPB is a `.mcpb` file that packages a local MCP server for one-click install in Claude Desktop. Because the server runs on the user's machine, it can reach systems behind your firewall, such as an issue tracker, internal wikis, and private databases. A remote connector runs on your servers via HTTPS and is accessed through Anthropic's infrastructure.

MCPB is also the choice for two related needs: zero-trust compliance inside corporate network boundaries, and privacy-sensitive operations that should not leave the user's machine. Distribution across Claude on web, mobile, and desktop is a need that points to a remote connector.